"Put checks in place" is a step of Anthropic's workshop "Claude Code, Level 1: From Ticket to Pull Request". Attendees do three things in it. They run this command in Claude Code:

```
/code-review
```

They also build a subagent that reviews the work against their own standards, and they add a hook that blocks a bad push.